Ultipa is a plugin listed in the Claude marketplace at claude.com/marketplace/plugins/ultipa. Its listing describes its purpose in one line: "Manage Ultipa Cloud instances and run GQL graph queries, algorithms, backups, and metrics from Claude." Once it is added to Claude, a user can handle Ultipa Cloud instances and work with graph data, written as GQL queries, from inside a Claude conversation.